File processing is one of the library groups pre-installed for the Claude API's code execution tool, the server-side tool that runs Claude's code in a sandboxed Python 3.11 container. The group has seven members: openpyxl, xlsxwriter, pillow, pypdf, pdfplumber, python-docx and python-pptx. Because the container has no internet access, additional file-handling packages cannot be installed at runtime.